**When the server checks a session budget**

A session budget in Claude Managed Agents (beta) is checked at two points when the session has async tools: ahead of every model request, and at the moment a script makes a call. It has to be set in the request that creates the session, with the amount in cents, so "500" is $5. The cap isn't a hard ceiling, because open work can carry on there and push the session's list cost beyond the budget.